**Published (MCP connector status)**

**Published** means that an MCP connector is live in the Claude directory, and nobody has to act. If the developer submitted an edit, the status card at the top of the connector's page in the developer portal says whether that edit is in review. The live listing stays until the edit is approved.